A code migration service runs on Claude Platform on AWS. Converting a large module takes more output than a single request permits, and the developer's retry loop restarts the conversion every time.

With Resumable Messages, the API can pause the turn and return a resumption token. The service sends that token with the complete blocks, and Claude proceeds from where it left off. On Claude Platform on AWS, the feature is in beta on the Messages API and requires the `resumption-2026-10-08` beta header. The supported models are:

- Claude Fable 5.2, Claude Fable 5.1, Claude Fable 5
- Claude Opus 5.6, Claude Opus 5.5, Claude Opus 5, Claude Opus 4.8
- Claude Sonnet 5.6, Claude Sonnet 5.5, Claude Sonnet 5
- Claude Haiku 5.5

The Claude Mythos family is absent from this platform's list, so the developer selects among the eleven models above.